**Q: I have three tools in my YAML body and added a fourth with `--tool`. I expected four. Why does the agent have one?**

The `ant` CLI for the Claude API merges a stdin body with flags, and when both set the same top-level scalar or array field, the flag wins. For arrays, winning means full replacement: any flag for that field discards the array from stdin and is not appended to it. Your single `--tool` therefore replaced all three tools from the YAML.

Repeated flags do append to one another, but not to the body's array. Put all four tools in the body, or pass four `--tool` flags. Scalars follow the same precedence, so on the beta command `ant beta:agents create`, a `--name` flag overrides a `name:` line in the body.